**Two options that loosen `sec-default`, compared**

`sec-default` is a mod built into Claude Code, meaning a plugin whose behaviour lives in a hooks module. It keeps an organization's controls out of reach of the plugins a person installs. Two of its four administrator options, set in managed settings, hand some of that reach back.

| | `allowModsToOverrideDenyRules` | `allowModsToWriteUserSettings` |
| --- | --- | --- |
| Who gains | Plugins a person installs | Any mod a person has, including one the model wrote into dev-mods |
| What opens | Answering over a settings deny rule on `tool.check`, and over every other deny and every ask there | Writing the user settings file and `keybindings.json` |
| Turned on by | The literal `true` only | The literal `true` only |

The first option restores what a person's plugins could do before `sec-default` held deny rules, and this one switch covers all that holds on that event. It also removes the whole protection called "The model's call waits for its check", which otherwise stops a person's mod from carrying out the model's call before the permission check has allowed it. When the option reads as unset, denies and asks keep holding, the plain prompt apart.

The second option is narrower. The file it opens is `settings.json` or `cowork_settings.json` in the config folder as first read, or the file that one links to, and the key bindings file is the one in that same folder. The write must come through `$.fs.write` or the mod's own Write or Edit. Three things behave as they do without the option: project and local files; a process, command or script that names a settings file; and a write made while the model's call on such a file is not allowed.